# One request, line by line: detaching an S3 bucket from an EFS workspace in Python

Enterprise Frontier Safeguards (EFS) is in beta, and it lets a workspace send its Sealed Safety Data to a customer-owned Amazon S3 bucket. This Admin API call, written with the Python SDK, takes that bucket off one workspace:

```python
client = anthropic.Anthropic()

workspace = client.beta.organization.workspaces.update(
    "wrkspc_01JwQvzr7rXLA5AGx3HKfFUJ",
    inference_data_privacy={
        "safeguards_storage": {"type": "internal"},
        "human_review": {"type": "enabled"},
    },
    betas=["efs-2026-10-01"],
)
```

**`inference_data_privacy`.** Two fields in this object can name your bucket: `safeguards_storage` and `transcripts_storage`. The call above assumes that only the first one does. If `transcripts_storage` names the bucket too, it also has to become type `internal`, and it can go in this same request.

**`"safeguards_storage": {"type": "internal"}`.** This line takes the workspace off EFS. Once the change takes effect, new Sealed Safety Data goes to Anthropic-managed storage, unless the workspace returns to Legacy Zero Data Retention (ZDR).

**`"human_review": {"type": "enabled"}`.** This turns Anthropic Human Review back on. It is included because Anthropic might refuse a detach that leaves Anthropic Human Review off.

**`betas=["efs-2026-10-01"]`.** The update passes this beta name.

Two things aren't visible in the code. The first is timing: a detach, just like an attach, doesn't take effect right away. The second is your organization's policy. If the policy requires customer-owned storage, or requires Anthropic Human Review to be off, Anthropic refuses the call with `workspace_policy_violation` for a workspace that keeps Sealed Safety Data. Change the policy first, then send the request.